Developers scripting a pause or unpause of an agent on a self-hosted Claude Managed Agents server write direct HTTP requests, using a tool such as `curl`. The reason is that no pause method exists to call in the SDK, and the `ant` CLI lacks one as well. A pause request is a POST to the agent's `/pause` path on the server.